**Some of my Claude eval cases need a PDF, and another flow needs a docker image. Am I breaking a format rule?**

There is no such rule. Eval cases for a Claude app follow no fixed schema, and you shouldn't force one. The single requirement is that each case carries everything the entry point consumes, the entry point being the function, endpoint or script that takes a user input and produces the output.

Often a plain prompt string is enough. Other flows need a prompt plus a PDF, a user profile, a conversation prefix, or a path to a docker image for an agentic environment. Your PDF flow and docker flow belong in separate evals anyway, at one flow per eval.